**Getting more deliberation from a routing agent**

Dispatchers at a snow-removal company say their crew-routing agent jumps to an assignment too quickly after checking a truck's status. The developer would like it to reason more, with evidence that any change took effect.

On the Claude API, effort is the setting to adjust when changing how much Claude thinks in a loop that uses adaptive thinking, for example with `claude-opus-5-6`. Token counts per turn show the result, which thinking summaries can't do. Run a fixed set of dispatcher questions, adjust effort, run them again and compare. In the Python SDK, total these across each turn's requests:

```python
output += response.usage.output_tokens
if details := response.usage.output_tokens_details:
    thinking += details.thinking_tokens
```

Thinking is included in the output total, and it returns as input on later requests, so keep both in view when comparing runs.